**I figured the delete-memory-store call authenticates the same way everywhere, just with my Anthropic key. Does it?**

It doesn't. Anthropic's examples for the beta Delete a Memory Store endpoint authenticate differently on each platform:

- **Claude API:** the request sends `Authorization: Bearer $ANTHROPIC_API_KEY`.
- **Claude Platform on AWS:** the request is signed with AWS SigV4 and adds the `x-amz-security-token` and `anthropic-workspace-id` headers.
- **Google Cloud (Anthropic managed):** the bearer token comes from `gcloud auth application-default print-access-token`, and the project and workspace ID go in the URL path.

All three examples use the DELETE method with `anthropic-version: 2026-10-21` and `anthropic-beta: agent-memory-2026-07-22`. Deleting a store removes its memories and memory versions and can't be undone.